The privacy-legal use-case-triage skill in Anthropic's claude-for-legal repository tells Claude to always end a PIA REQUIRED or DPIA MANDATORY result by offering to begin the Privacy Impact Assessment: "Want me to start the PIA now? I can run the intake questions and produce the assessment document without you needing to run a separate command." On a yes, Claude loads the `pia-generation` skill in the same conversation and passes along the activity description and triggers already identified. On a no, the triage result stands, and the PIA can be run any time with:

```
/privacy-legal:pia-generation [activity]
```